A quality technician asks to close out a finished defect case just before going on leave. The dashboard happens to be unreachable at that moment, and she needs to know whether her request took effect.

The live-dashboard rules of the Claude for Manufacturing plugin cover this for the Quality Register, the page that tracks NCRs (nonconformance reports) run through the plugin. If the register is unavailable in that run, the skill is told to say that the close was **not recorded** and that the register was not updated. It must never report the NCR closed. The same rules forbid the words "updated" or "published" on a run where nothing was published, and they forbid offering to publish "later", since that promises a run nobody has scheduled. The technician learns that the close still has to be requested again.